**My understanding is that the artifact activity data in the Claude API's beta organization analytics isn't a top-N ranking, and I get every bucket that has data. Have I got that right?**

Yes. Artifact activity in the beta organization Analytics API is organized along two axes: the canonical MIME type, which has 8 values including `other`, and shared versus private. Crossing those two axes gives a small, finite cube. Because the space is that small, the response is the full set of non-empty buckets rather than a ranked or paginated list. Note the word "non-empty": a combination of MIME type and sharing status with no activity is not part of that set.